**`HandleItem` (Go) and `handleItem()` (TypeScript) call shapes**

`HandleItem` in the Go SDK and `handleItem()` in the TypeScript SDK each service a single work item that has already been claimed, with no polling. They form the entrypoint of a per-session sandbox in self-hosted Claude Managed Agents (beta). Go takes a context plus empty `environments.HandleItemOptions{}`; TypeScript takes no call arguments and receives its abort signal through the constructor.

```go
environments.NewEnvironmentWorker(client, environments.EnvironmentWorkerOptions{Workdir: "/workspace"}).HandleItem(ctx, environments.HandleItemOptions{})
```
```typescript
new EnvironmentWorker({ client, workdir: "/workspace", signal: controller.signal }).handleItem()
```